As of the July 2026 administration, US bar candidates faced three kinds of exam: the NCBE's NextGen Bar Exam, which had launched in some jurisdictions; the traditional Uniform Bar Exam (MBE + MEE + MPT), which other jurisdictions kept giving; and separate state-specific exams like the ones in California, Louisiana and Puerto Rico. This picture of a bar exam in transition is the one given by `bar-prep-questions`, a skill in the law-student plugin of Anthropic's claude-for-legal GitHub repository.